**Most of my batch items are short product reviews, but a few are entire books. I've been assuming one flat Haiku 5.5 rate. Is that safe?**

No, because Claude Haiku 5.5 is priced by prompt length in the Message Batches API, with the dividing line at 100,000 tokens. Prompts up to 100,000 tokens, like your reviews, cost $0.05 / MTok (million tokens) for input and $0.25 / MTok for output. For prompts over 100,000 tokens, the rates are $0.25 / MTok input and $1.25 / MTok output, five times as much. Estimate the book-length items separately if they pass that threshold.

Claude Haiku 4.5 is listed with a single pair of batch rates: $0.50 / MTok for input and $2.50 / MTok for output. Both Haiku 5.5 tiers are below that.